**Voice mode in the Claude apps: an overview**

Voice mode turns a chat with Claude into a complete spoken conversation. A person says the prompt aloud instead of typing it and hears Claude's reply instead of reading it, which suits moments when the hands are busy but the mind is free. Text and voice can be mixed, because a single conversation can move from one to the other.

Every plan includes the feature: Free, Pro, Max, Ultra, Team, and Enterprise. It runs on Claude Mobile (iOS and Android), Claude Desktop, and the web, although it is built to work best from a phone. Talking with Claude from an Apple Watch is possible too.

A spoken conversation can draw on outside information. While in voice mode, Claude can use web search along with the tools that the person has connected, such as Gmail, Google Calendar, Google Docs, and Slack.

One capability is narrower than voice mode itself. Giving Claude a task, like making a presentation, and continuing to talk while it works is offered on Pro, Max, Ultra, and Team plans. Free and Enterprise plans have voice mode without tasks, and tasks aren't available in Claude for Apple Watch.

Voice mode can run on the same Claude models as text chat, so it can keep up with harder questions as well as quick ones. The person's plan determines which models are on offer. At startup, voice mode picks the model last used in text chat (Sonnet, Opus, or Haiku, for example) and automatically moves to the latest generation of that model. Claude Fable is not currently available in voice mode.